Some questions sent to a gardening Q&A app get declined by Claude Fable 5.2, and the developer has sketched a loop that catches each decline and resends the question to a different model. He would prefer not to maintain it.

Claude Platform offers two routes for re-running declined requests on another model: set `fallbacks: "default"`, or build your own retry. The parameter route has conditions:

- `fallbacks` is in beta.
- It is offered on the Claude API and on Claude Models on Google Cloud (Anthropic managed).
- The request needs the `server-side-fallback-2026-07-01` beta header.

The gardening app calls the Claude API, so he can add the header and `fallbacks: "default"`. An app on a platform outside those two keeps the home-made retry, triggered by `stop_reason: "refusal"`.